Two terminals are involved when you update restored records in self-hosted Claude Managed Agents on Kubernetes. The second is where you point your client at the server and do the correcting. The first does nothing but keep port 8400 of the server forwarded to `127.0.0.1`, so the command in it must stay running. That command is `kubectl port-forward`, with `$server` set to the name of your server's Deployment:

```bash
kubectl -n cma-server port-forward --address 127.0.0.1 svc/$server 8400:8400
```